**Web fetch unavailable in Cowork**

Web fetch handling in Cowork changed with Claude Desktop v1.44121.1, released 2026-09-02, for the case where the feature isn't available for a user's organization. Before the release, Claude retried and reported failed fetches. Afterward, Claude said that web fetch wasn't available. The change appeared among the Cowork items of that version and concerned what Claude did in that situation.